**Settings > Workspaces** is the Claude Console page for managing workspaces in Claude Models on Google Cloud (Anthropic managed), the Claude API run by Anthropic and reached through a Google Cloud project. Right after setup, the new Anthropic organization holds a single workspace, called the Default Workspace. This page is where you add further ones. It also lets you rename or archive workspaces, with one exception: neither action is available for the Default Workspace.